**AWS role connection in Claude Tag: supported partition**

An AWS role connection lets Claude, in Claude Tag, sign in to an IAM role with a short-lived identity token and call AWS with that role's permissions. It accepts roles only from AWS accounts in the standard AWS partition, where a role ARN looks like `arn:aws:iam::123456789012:role/ClaudeTag`. Roles located in AWS GovCloud (US) can't be connected this way, and neither can roles in AWS China.